**Get Connector Request: unrequested connectors**

Get Connector Request (`GET /v1/organizations/connector_requests/{directory_connector_id}`) is an endpoint in the Claude API's beta Connectors API for Claude Enterprise organizations. It returns the organization's Connector Request, the gathered member requests for one directory connector. If no current member of the organization has asked for that connector, the endpoint responds with HTTP `404`. The condition concerns current members specifically. The same status also comes back for other reasons, such as a missing `anthropic-beta: ce-connectors-2026-09-16` header.